An exec memo, a slide outline or a Slack update, written in a company's own tone, can be produced by Claude from the information that the Rampify plugin captures. That claim comes from Rampify's Claude marketplace listing, which presents the plugin as a tool for SEO and AI search visibility across Google search and AI search.